# Worked example: which matters get an oc-status draft?

The oc-status skill in the litigation-legal plugin of anthropics/claude-for-legal, an Anthropic GitHub repository, produces weekly status-request emails to outside counsel. It writes a markdown draft per matter and adds Gmail drafts when the Gmail MCP integration is available. A default filter over the portfolio log decides which matters are in scope:

- `status != closed`
- `outside_counsel.firm != null` AND `outside_counsel.lead != null`
- last update more than 10 days old, OR a `next_deadline` within 21 days

Suppose a hypothetical log holds five matters and the Gmail MCP is authenticated.

**Matter A** is open, has a firm, lead and email address, and was last updated 15 days ago. It qualifies through the age of its last update and receives both a markdown draft and a Gmail draft.

**Matter B** is open and fully staffed, was updated 4 days ago, and has no deadline in the next 21 days. The skill tells Claude to skip matters updated in the last 10 days, because there is no need to re-ping.

**Matter C** is closed, so it fails the first condition.

**Matter D** names a firm but has no lead. It fails the second condition.

**Matter E** matches Matter A except that `outside_counsel.email` is null. A Gmail draft needs an address, so none is created, but the markdown draft is still produced.

Flags change these results. With `--all`, every active matter is drafted regardless of recency, which brings in Matter B. An ad-hoc request for a single matter uses the slug flag with that matter's short identifier:

```
/oc-status --slug=foo
```

Passing `--no-gmail` would leave Matter A with markdown only, even though the Gmail MCP is available.